**`aiohttp.ClientConnectionError` in the Anthropic SDK for Python**

`aiohttp.ClientConnectionError` maps to `httpx.ConnectError` in the `transport.py` file of the httpx-aiohttp copy vendored in the Anthropic SDK for Python. Upstream httpx-aiohttp maps the same exception to `httpx.ConnectTimeout`. The entry belongs to `AIOHTTP_EXC_MAP`, and Anthropic PBC changed it so that a connection that fails without timing out is not reported as a timeout.

| Version | `aiohttp.ClientConnectionError` maps to |
|---|---|
| Vendored in the SDK | `httpx.ConnectError` |
| Upstream | `httpx.ConnectTimeout` |